`block.type == "text"` is the test that Anthropic's Python batch content moderation code applies to `response.content`, the blocks returned by the Claude API. `next` takes the first block that passes, and that block's `.text` goes straight into `json.loads`.

```python
text_block = next(block for block in response.content if block.type == "text")
assessment = json.loads(text_block.text)
```

The prompt prepares for this direct parsing. It says "Respond with ONLY a JSON object" and adds "Do not include markdown formatting or code fences in your response."